`thinking` blocks from Claude Mythos 5.2 go back to the Messages API exactly as received, on every turn. That includes blocks that are empty. They also depend on the account: the API drops Claude Mythos 5.2 thinking blocks that a different account produced. A stored conversation should therefore be replayed through the account that generated it, or through an account linked to that one.